Tomasz freelances alone on a Max plan, so he is puzzled when Claude Code answers `/bug` by saying the command is disabled by his organization's policy. Two days earlier on the same laptop, a report he tried to send had failed with this:

```text
Couldn't send feedback: Feedback has not been enabled for your organization.
```

That refusal explains it. After the feedback service refuses a report, `/feedback` and `/bug` can answer with the "disabled by your organization's policy" message for seven days, counted from the refusal, on that machine. This holds on every plan, including Pro and Max, in Claude Code v2.1.319 and later.

Tomasz has five days left to wait. Once the seven days have passed, he sends a report again to find out whether the service still refuses it.